**Q: Tried putting my server's URL inside the `mcp_toolset` object. Feels tidier. Is that where it belongs?**

It belongs in the other array. The MCP connector (beta) in the Claude Messages API divides its setup into two components. The `mcp_servers` array holds server definitions, which are the connection details: URL and authentication. The `tools` array holds an `mcp_toolset` entry, which decides which of the Model Context Protocol (MCP) server's tools are enabled and how they are configured. The toolset finds its server by name, as in this Python excerpt:

```python
mcp_servers=[
    {
        "type": "url",
        "url": "https://example-server.modelcontextprotocol.io/sse",
        "name": "example-mcp",
        "authorization_token": "YOUR_TOKEN",
    }
],
tools=[{"type": "mcp_toolset", "mcp_server_name": "example-mcp"}],
```

Send both parts on each request.